A researcher's saved prompts tell Claude Code to create a team of agents first, hand out work, and delete the team at the end. After updating, the creation and deletion steps have nothing to call.

Claude Code 2.1.178 (June 15, 2026) removed the agent teams tools `TeamCreate` and `TeamDelete`. Agent teams depend on an experimental environment variable:

```
CLAUDE_CODE_EXPERIMENTAL_AGENT_TEAMS=1
```

With it set, every session got one implicit team in that release. Teammates are spawned directly with the Agent tool's `name` parameter, and no setup step is needed.

He can drop the create and delete instructions from his prompts. One leftover to watch is the Agent tool's `team_name` parameter: it is still accepted, but it is ignored, so passing it has no effect on which team a teammate joins.